AWS Startup Advisor is a Claude marketplace plugin whose listing on claude.com includes help with credits and offers in addition to technical work. The listing says that the plugin answers a user's questions about eligibility for AWS Activate credits. It also states that the plugin finds startup offers that the user can use. These two functions are described alongside architecture recommendations, migrations and incident investigation.